**Identity provider**, on the **Client authentication** tab of a Linked billing (beta) app in the Claude Console, selects the issuer that signs the back end's tokens. AWS, Google Cloud, and Kubernetes are examples. To add an issuer, click **Register a new issuer**, fill it in, and click **Register**. A provider missing from the listed identity providers can still be used, because any OpenID Connect provider can be registered as a federation issuer.